Kofi upgraded the code generator that produces his Claude Code plugin. On some days the new plugin appears in his interactive session by itself. Today the session still uses the old one.

His plugin has a `command` source, meaning Claude Code runs a command and hashes what it produces to derive the version. When the hashed output has changed, Claude Code installs the result as a new version and reloads it in the running interactive session. That explains the days when nothing was required of him.

There is one case where it holds back. If reloading would invalidate the session's prompt cache, the session keeps the old version until Kofi forces the reload:

```
/reload-plugins --force
```

The new version is already installed at that point, so only the running session is behind.